Whether a rival is ahead of, level with or behind the drug under study is judged purely on development timing, meaning stage and stated milestones, in Anthropic's asset-comps skill (anthropics/life-sciences repository); efficacy and safety play no part in that placement. The values come from `timeline` in findings.json and fill the last column. Earlier columns give stage with region and next milestone, efficacy on the endpoint that matters with trial and population, safety, and dosing and route. "Not publicly available" may be written only where findings.json says it. Together these define the competitive map's Main rivals table.